**Could someone decode this object from a Claude API response, field by field?**

```json
{
  "type": "content_block_location",
  "cited_text": "These are important findings.",
  "document_index": 2,
  "document_title": "Custom Content Document",
  "start_block_index": 0,
  "end_block_index": 1
}
```

It is a citation into a custom content document, meaning a document that you supplied as a list of text blocks. The `type` value `content_block_location` signals that. `cited_text` is the exact passage, and it is not counted toward output tokens. `document_index` 2 is the third document in the request, as counting begins at 0, and `document_title` names it.

The last two fields give the range of blocks. The start is 0-indexed and the end is exclusive, so 0 to 1 covers the first block and nothing else.